Hannah runs the on-call rotation for an insurance startup and is drafting a runbook. One entry covers rejected document uploads to Anthropic, and she wants the full list of named failures that an engineer might meet at 3 a.m.

For the Claude API's beta Upload File method, `POST /v1/files`, there are five method-specific error codes:

- `claude_code_key_creator_not_member`
- `cmek_key_disabled`
- `cmek_key_network_blocked`
- `organization_on_hold`
- `storage_quota_exceeded`

Every one of them arrives with HTTP status 400, and each is found as the value of `error.details.error_code` in the response body. An alert keyed only to the status would lump all five together, so Hannah gives each code string its own runbook line. She adds a last line for the general HTTP errors, which any Claude API method, this one included, can also return.